**Which platforms have Claude's tool search? Still beta anywhere?**

The tool search tool, Claude's on-demand tool discovery feature, is stable on each of these platforms:

- Claude API
- Amazon Bedrock
- Claude Platform on AWS
- Claude Models on Google Cloud (Anthropic managed)
- Claude Models on Google Cloud (Google managed)
- Microsoft Foundry

One exception affects how you call it. On Amazon Bedrock's bedrock-runtime, tool search is also stable, but it is offered through the InvokeModel API and not through the Converse API, so requests that use it there must go through InvokeModel. On any platform, the model has to be Claude 4.5 or later.